**413 and the per-endpoint byte maximums**

`request_too_large` is the Claude API error type for HTTP 413, raised when a request has more bytes than its endpoint permits. On the first-party Claude API the maximums are:

| Endpoint type | Maximum request size |
| --- | --- |
| Messages API | 128 MB |
| Token Counting API | 128 MB |
| Batch API | 256 MB |
| Files API | 500 MB |

These figures are for the first-party API, where Cloudflare returns the error before the request gets to the API servers.